**What's the token penalty for requiring a tool call on Claude Opus 5 or Sonnet 5?**

It is 120 tokens. The Claude API automatically adds a system prompt that enables tool use, and setting `tool_choice` to `any` or `tool` instead of `auto` or `none` makes that prompt larger. Four models share the same 120-token step:

| Model | `auto`, `none` | `any`, `tool` |
| :-- | :-- | :-- |
| Claude Opus 5 | 286 | 406 |
| Claude Haiku 5.5 | 286 | 406 |
| Claude Opus 4.8 | 290 | 410 |
| Claude Sonnet 5 | 354 | 474 |

These counts assume that the request provides at least one tool, and they exclude your tool definitions. Other models have different gaps: Claude Opus 4.7 goes from 675 to 804.